A developer maintaining a recipe generator logs a failure only when the HTTP call to Claude goes wrong. His dashboard shows no failures, yet users report cut-off recipes and the occasional declined request.

The Claude Messages API reports these two kinds of outcome in different places. Stop reasons belong to successful responses: `stop_reason` is part of the response body, it indicates why generation stopped normally, and the response contains a message. A recipe that hit the token limit arrives this way with `max_tokens`, and safety classifiers return `refusal` as a normal HTTP 200 response.

Errors are failed requests. They come with a 4xx or 5xx HTTP status code, indicate that processing the request failed, and contain error details. A 429 for an exceeded rate limit is one example.

His logging therefore needs both checks: the HTTP status for failed requests, and `stop_reason` on every request that succeeds.